On Monday morning Grace, a support operations lead, finds that her organization's notifications from Anthropic have stopped. She wants to know whether someone on her team switched them off or whether Anthropic did.

The `anthropic_beta_organization_webhook` data source in the Anthropic Terraform provider (public beta) reads a webhook endpoint that belongs to the organization. Its read-only `disabled_reason` attribute, a String, says why Anthropic disabled the endpoint automatically. It is an empty string in two cases: when the endpoint is enabled, and when the user disabled it. An empty value alone is therefore ambiguous, and Grace reads it next to `state`, which is "disabled" or "enabled". With `state` at "disabled", text in `disabled_reason` gives Anthropic's reason for the automatic disabling, while an empty string points to her own side having disabled the endpoint.